**Q: Once role and tier are saved, I figured ai-governance-legal's `/ai-inventory` just looks up my EU AI Act obligations in a built-in matrix. Isn't that how it works?**

No. The inventory stores each system's role, its risk tier and the basis for each, but it deliberately contains no hardcoded role × tier → obligations table. When a user asks "what are my obligations for System X?", the skill tells Claude to do the analysis in conversation and tag it `[verify]`. If a formal impact assessment is needed, Claude is to route the user to `/ai-governance-legal:aia-generation`. The skill describes the inventory as a registry for the lawyer, who owns the obligation analysis.